Title, non-infringement, merchantability, and fitness for a particular purpose are the four warranties or conditions named as disclaimed when a contributor submits original work to Anthropic, PBC under the contributor agreement for Claude for Financial Advisors. The list is not exhaustive, since the work is provided "AS IS" with no express or implied warranties or conditions of any kind. Two exceptions apply: where applicable law requires otherwise, and where it has been agreed to in writing. These terms come from Section 6 of the project's Individual Contributor License Agreement v2.2.